A repeat import in Claude Desktop on third-party (3P) behaves differently depending on the file. The same export file creates no duplicates, with two exceptions: the first import couldn't copy a session's attached files or output files, or the automatic copy has since copied the imported data to a new configuration. Importing the same file again also brings back a design or slide deck that was deleted on the new device. With a new export, a session that changed on the old device since the last export arrives as a separate session.